A houseplant subscription shop runs on Claude Platform on AWS, and its lone backend developer wants a Monday email summarizing any review cases and notices open on the account. She cannot tell which permissions the mailer's role needs.

Access is controlled by AWS IAM, where each API route maps to an action in the `aws-external-anthropic` namespace. The compliance review read routes use actions that start with `Reveal`:

```text
GET /v1/compliance/review/cases        RevealAccountComplianceReviewCases
GET /v1/compliance/review/cases/{id}   RevealAccountComplianceReviewCases
GET /v1/compliance/review/notices      RevealAccountComplianceReviewNotices
GET /v1/compliance/review/items/{id}   RevealAccountComplianceReviewItem
```

One action covers both the case list and a single case. Notices and items each have their own. Since none of these names begins with `Get` or `List`, wildcards on those two verbs do not match them. CloudTrail records all four routes as Management events, its class for control-plane operations.